**Finding the ceiling on a tool**

Sam, a help-desk lead at a Claude Enterprise marketing agency, hears that a designer must approve every call to one tool and cannot turn that off. Sam wants to see what limit the owner set.

The `tool_policies` array on each connector from `GET /v1/organizations/connectors` (beta Connectors API, Claude Enterprise only, header `anthropic-beta: ce-connectors-2026-09-16`) gives the most the owner lets members allow per tool. Each entry has a `tool_name`, or `*` for the connector-wide default, and a `max_permission`: `allow` (Claude calls the tool without asking), `ask` (the member approves each call) or `blocked` (the tool cannot be used).

```json
"tool_policies": [
  {"max_permission": "allow", "tool_name": "*"},
  {"max_permission": "ask", "tool_name": "publish_post"}
]
```

Here `publish_post` is capped at `ask`. A tool without an entry is unrestricted. The `*` entry comes first, then entries by `tool_name`, each name once.